**Can a tool become available partway through a conversation?**

*My understanding was that Claude's tool set is fixed from the first turn. I'd like a refund tool to appear only later in the chat. Is that impossible?*

The Claude beta Messages API supports this with a `tool_addition` block, a mid-conversation directive that makes a tool available. The tool is offered to the model from that point in the conversation onward. The block's `tool` field refers to a tool or an MCP toolset declared in the request's `tools`.

```json
{
  "type": "tool_addition",
  "tool": {"type": "tool_reference", "name": "issue_refund"}
}
```

Here `issue_refund` is declared in `tools`. Other forms of `tool`, such as an inline definition, require the `inline-tools-2026-09-15` beta.